Carta Healthcare implemented Anthropic models through Amazon Bedrock, with AWS listed as the partner in its Claude customer case study. The company uses Claude in Lighthouse, a platform that suggests answers to clinical registry questions from medical records. Its VP of Engineering, Andrew Crowder, described the effect of this setup: "Carta Healthcare's implementation of Anthropic models via Amazon Bedrock has allowed for rapid and secure deployment of the newest models."